**Replace the stored token whenever a customer relinks**

After a connection ends and the customer links a second time, an app that keeps sending the token it saved earlier can be refused. In Claude Platform OAuth linked billing (beta), access tokens don't carry over between connections, so the request needs the one issued by the new connection. Sometimes a `connected` customer stays refused with no old token and no seconds-old connection to blame; then pass a refused request's ID to Anthropic support or your Anthropic account team. The stale token shows itself as 403 `user_profile_billing_not_authorized` or 401 `authentication_error`.